Managing and caching Server-to-Server (S2S) OAuth tokens is the job of the **oauth** skill, while calls to Zoom's account management and reporting endpoints fall to **zoom-rest-api**. Real-time event notifications come from a third skill, **webhooks**. This division of work appears in the Zoom plugin for Claude, in its guide "Backend Automation with Server-to-Server OAuth", which requires the first two skills, treats oauth as the primary one, and lists webhooks as an additional skill used.